A school district's reporting developer runs two Redshift queries together, one filtered by a start date and one by an ID, and asks whether each query gets its own list of values. It does not. In the Amazon Redshift Data API reference within the redshift plugin of Anthropic's claude-tag-plugins repository, `BatchExecuteStatement`, which runs several statements as one transaction, accepts a single `Parameters` array shared by every statement in the batch. Each statement can use a subset of it, but every parameter must be referenced by at least one statement.

Alongside the connection fields, her request could include:

```json
{
  "Sqls": ["SELECT * FROM t WHERE id = :id", "SELECT * FROM t WHERE day >= :start"],
  "Parameters": [{"name": "id", "value": "42"}, {"name": "start", "value": "2024-01-01"}]
}
```

If she removes the second query, she should remove `start` as well.